**If I let Ads by Markifact manage my campaigns from Claude, nothing gets changed until I sign off. Have I got that right?**

Yes, that matches how the Ads by Markifact plugin is described in the Claude marketplace, where the listing says, "Every change waits for your approval." The same listing sets out what Markifact does across the ad platforms it supports. It builds campaigns and ads. It manages budgets, bids, keywords and audiences. It also runs reports and audits for PPC (pay-per-click) and paid social advertising. By the listing's account, a change such as a new bid or an adjusted budget is held until the user approves it.